A template can reach Claude in two forms during a co-authoring session: as a link to a shared document, which Claude is to fetch using the appropriate integration, or as a file, which Claude is to read. The prompt for either comes when the user offers a template or names a document type, at which point Claude asks if there is a template document they can share. Anthropic sets out this handling in the Context Gathering stage of its doc-coauthoring skill in anthropics/skills.